**Q: My Claude telemetry destination switched itself to Disabled over the weekend. I assume the spans are queued and will backfill when I turn it on again?**

They won't. For as long as a destination (the OTLP endpoint that receives your OpenTelemetry spans) is disabled, the Claude API drops the spans meant for it, and enabling it again does not send them.

The API disables a destination in two cases: the endpoint answers with a `3xx` redirect, or every delivery fails for 24 hours. Hover over **Disabled** in the **Delivery** column of the Console's OpenTelemetry settings page to see the reason. If it was a redirect, use the URL that the endpoint redirects to, because the API doesn't follow redirects.